**Claude for Excel and Claude for Word: required add-ins for the reserve review**

Claude for Excel and Claude for Word are the two add-ins that Claude Academy's reserve review workflow lists as required context, and both have to be installed. Claude for Excel is where the user fixes the reserve workbook after Claude has flagged broken formulas. Claude for Word is where the narrative for the filing memo is written. The formula validation that comes before these stages runs in a conversation with Claude.